A finance director reviewing security spending wants automated work expressed in a unit she can compare with staff time. Anthropic's case study on eSentire, a managed detection and response provider, gives such a conversion for its Atlas platform, which uses Claude for autonomous threat investigations. Over 12 months, Atlas executed more than 5 million tool calls, the individual actions an agent takes, such as querying threat intelligence or analyzing identity activity. According to the case study, those calls represented 468,000 hours of equivalent expert effort. Each call averaged roughly 5 minutes of analyst work. The hours figure describes equivalent effort, the amount of expert labor that the calls stand for.